**Q: Our codebase has a token function, a `GoogleAuth` object, and ADC on the machine. If more than one is available to `AnthropicGoogleCloud`, which one wins?**

The `AnthropicGoogleCloud` client in the TypeScript package `@anthropic-ai/google-cloud-sdk` authenticates with a Google bearer token and picks its source in a fixed order:

1. An explicit `bearerTokenProvider`, a function you supply that returns a token.
2. A `googleAuth` or `authClient` option, built with google-auth-library.
3. Application Default Credentials (ADC).

If you pass both your token function as `bearerTokenProvider` and a `googleAuth` object, the function supplies the token. If you pass only `googleAuth` or `authClient`, it overrides ADC. The client falls back to ADC when none of these options is given.